`allowed_domains` on `web_fetch` remains necessary in Claude Managed Agents (beta) even though the tool opens only URLs already seen in the session. That seen-URL rule lowers the chance that injected text assembles a link carrying private data, but new URLs can still arrive through end-user text, search results, fetched pages and custom tool results. Restrict the environment's network too, because `bash` is not bound by a domain list on `web_fetch`. The Messages API has a similar URL rule whose list of sources differs.